A conference-scheduling agent built on Claude Managed Agents places hundreds of talks without trouble, then stalls when speaker conflicts force a rethink of the whole plan. The developer's workaround is a custom tool that forwards the problem to a second model and pastes the reply back.

An advisor covers this case. Since August 7, 2026, a Claude Managed Agents session can be given one: a model at least as capable as the agent's own, which the session's primary thread can consult mid-turn for strategic guidance.

To set it up, the developer adds a `{"type": "advisor"}` entry to the agent's multiagent roster and names the `model` to consult. The capability condition limits the choice, because a model weaker than the scheduling agent's own does not fit the role.